A recipe app that Hana built for Android phones has loyal users, and some of them have asked to use it in a headset. She has only ever designed for a flat phone screen and wonders what must change.

The skill for her case is hz-android-2d-porting, part of the Meta VR plugin in the Claude marketplace. It guides the porting of existing Android 2D apps to Meta VR and Horizon OS, and its description says to use it "when adapting a mobile Android app for Meta VR." Hana's app already exists and is a mobile Android app, so it fits that condition.

The skill covers three areas: input adaptation, panel layout and design requirements. Hana adds the plugin with "Add to Claude" on its marketplace page, and those three topics give her the outline of the port.